The new Claude experience on Enterprise runs each cloud session in its own isolated virtual machine. Credentials for connectors, the integrations through which Claude reaches a company's tools, are kept outside that machine. Anthropic lists this among the protections for sensitive business data that it says it is continuing to harden as Claude takes on longer, more complex work.